**Leftover messages after stopping a task (Python Agent SDK)**

Messages from a stopped task remain waiting in the stream of a Python Agent SDK client, including the `ResultMessage` for that task. A program has to consume them with a `receive_response()` loop before it can read the answer to a later query. The cause is the design of `ClaudeSDKClient.interrupt()`: it signals a stop and does not clear the buffer.

```python
async def stop_and_drain(client):
    await client.interrupt()
    async for message in client.receive_response():
        print(message)
```